**`vN/change.md` written directly**

`vN/change.md` is the per-round file describing the change tried while hill-climbing a Claude-powered app on an eval. It often holds the rationale from an analyzer subagent that studied train transcripts, but it can be written directly with no analyzer at all. Two situations allow the shortcut: the user has named a specific fix, or the last round's result points straight at one. When the next change is not already clear, the analyzer is spawned.